**Should I audit the setup component's certs against the requirements list?**

*Before go-live I was going to walk through every MCP tunnel certificate rule line by line. We didn't issue anything ourselves, though. The setup component did it all. Worth the afternoon?*

You can skip it. The setup component for MCP tunnels (in research preview on Claude Platform) generates compliant certificates automatically, so the CA and server certificate it produces already meet the rules. The list of requirements, covering extensions, key sizes, signatures and names, applies only when you issue certificates through your own PKI (public key infrastructure). If your team later replaces the generated certificates with ones from its own certificate authority, the requirements apply from that point, and you should check both the CA certificate and the server certificate against them.